**Do I have to bring my own encryption key to use Enterprise Frontier Safeguards?**

*I'm listing what we need before we set up Enterprise Frontier Safeguards on Claude Platform. I was told both a bucket and a key are mandatory. Is that right?*

Only one of the two is mandatory. Enterprise Frontier Safeguards (EFS), currently in beta on Claude Platform, needs a storage bucket that your organization owns. A customer-managed key, meaning an encryption key that you create in your own key management service, is a choice you can skip. If a workspace has no such key attached, it falls back to a key that Anthropic manages. Put the bucket on your list of prerequisites, and add the key only if you want the workspace's data encrypted with your own key.